**Q: I'm new to localization tools. What is Reversia ultimately aiming for, beyond getting the words right?**

Co-founder Anatole Rozan described the aim in Anthropic's case study on Reversia, which translates Shopify stores with Claude: "The goal is that after six months on Reversia, the AI translates as if it were an internal team member who knows your brand inside out." He presented this as a goal, with six months of use as the time frame.

Rozan also said what he credits for it: "Claude's ability to reason about context, not just words, is what makes that possible." When he made these remarks in the case study, Reversia was running Claude Sonnet 4.6 as its primary translation model.